The Deepgram Console, at console.deepgram.com, is where developers obtain a free Deepgram API key and free credits, according to the Deepgram README in the Claude Cookbooks (anthropics/claude-cookbooks). The README links to the signup page, console.deepgram.com/signup. With the key and credits, developers can start building on Deepgram's speech, text and intelligence APIs.